Permission modes in Claude Code decide whether a tool call runs and whether you are prompted first. Isolation has a different job: it restricts what a command can access once it runs. The two work together. When a permission mode lets actions run without asking you, an isolation boundary such as a container, a VM, or the sandbox runtime limits what those actions can reach.